**Q: In the "Ship Your First Managed Agent" workshop's INC-2101 record, I assumed the team rewrote the slow query and then added a test so it couldn't come back. Did I get that right?**

No on both counts. In this fictional record, dated 2026-02-11, the fix for the N+1 query regression (one query per request becoming one per item) was to revert the offending commit, 5d0c7aa. Recovery took four minutes. The test was only planned: INC-2101 lists a query-count regression test in CI for the checkout and cart handlers as a "Follow-up that never shipped", with storefront named as the owner. The record notes that this item was still open as of April. The file is mock data in Anthropic's anthropics/cwc-workshops repository on GitHub.